**Q: How does ABC Legal handle rollbacks and model choice across its agent fleet?**

In ABC Legal's Claude Managed Agents setup, every push creates a new agent version with optimistic locking, and rolling back is trivial. Changing an agent's model is a one-line change. As described in Anthropic's August 17, 2026 customer story, the company's default for most agents is Claude Sonnet. It uses Claude Haiku for high-volume and fast tasks, and Claude Opus when deeper reasoning justifies the cost. Versioning and model flexibility were among the capabilities that proved especially important to ABC Legal at scale.